**`CLAUDE_CODE_ENABLE_TELEMETRY` and the exporter selectors in Claude Code**

`CLAUDE_CODE_ENABLE_TELEMETRY=1` switches on telemetry collection in Claude Code and is required for any OpenTelemetry export. Two further variables pick the exporters. `OTEL_METRICS_EXPORTER` takes `console`, `otlp`, `prometheus` or `none`. `OTEL_LOGS_EXPORTER`, which covers logs and events, takes `console`, `otlp` or `none`. Each accepts a comma-separated list of exporter types, and the value `none` disables that signal.

```bash
export CLAUDE_CODE_ENABLE_TELEMETRY=1
export OTEL_METRICS_EXPORTER=otlp
export OTEL_LOGS_EXPORTER=otlp
claude
```